Self-hosted runners changed how they respond to a refused repository in Claude Code 2.1.274, released September 17, 2026. When the git host refused a read-only repository at the access check, the runner began skipping that repository. Previously such a refusal failed the session start. The change was reported for read-only repositories.